**Safe model picks for a two-cloud deployment**

*We deploy to both Claude Platform on AWS and Claude Models on Google Cloud (Anthropic managed). Which models get compaction on both, so we can share one config?*

Both platforms support compaction (summarizing older conversation context) in beta, through the Messages API and through Managed Agents, for this shared set:

| Family | Versions |
| --- | --- |
| Claude Fable | 5.2, 5.1, 5 |
| Claude Opus | 5.6, 5.5, 5, 4.8, 4.7, 4.6 |
| Claude Sonnet | 5.6, 5.5, 5, 4.6 |
| Claude Haiku | 5.5 |

Claude Haiku 4.5 joins the set on both platforms for Managed Agents only. Leave Claude Mythos models out of a shared config, because Claude Platform on AWS lists none of them for compaction.